The Tabs MCP connector, a Model Context Protocol (MCP) connector in the Claude marketplace, has five customer and merchant tools: `customers_get`, `customers_list`, `customers_contacts_list`, `list_merchants` and `merchants_info_get`. It also has four product and item tools, named `products_get`, `products_list`, `items_get` and `items_list`. AI assistants like Claude use the connector to query billing, revenue and contract data.